# Lab exercise: a lease reviewer in Python

**Brief.** Define a Claude Managed Agents (beta) agent on `claude-opus-5-6` that can review hundreds of lease documents. It needs no web access. Use a platform other than Amazon Bedrock, where the `multiagent_20261001` type is unavailable.

**Step 1: pick the mechanism.** Work with this many pieces suits dynamic workflows. The agent writes a workflow, a program that runs many agents in phases and merges their returns. The server runs it in the background as a workflow run while the agent carries on or ends its turn.

**Step 2: write the definition.**

```python
agent = client.beta.agents.create(
    name="Lease Reviewer",
    model="claude-opus-5-6",
    system="You review leases. For more than a few leases, start a workflow run. Review one or two yourself.",
    tools=[
        {
            "type": "agent_toolset_20260401",
            "configs": [
                {"name": "web_search", "enabled": False},
                {"name": "web_fetch", "enabled": False},
            ],
        },
    ],
    multiagent={"type": "multiagent_20261001", "workflows": {"type": "enabled"}},
)
```

**Check your understanding.**

1. *Which part removes web access tools?* The `configs` list on the agent toolset, which disables `web_search` and `web_fetch` by name.
2. *Which agents will a run use?* No `workflows.predefined_agents` list was given, so the workflow defines all of them as inline agents.
3. *On which model?* `claude-opus-5-6`, since inline agents take the model of the agent that the session runs. Another model would need a separately created agent listed in `workflows.predefined_agents`, and a run may mix listed and inline agents.
4. *Why might the batch finish sooner?* A run's agents can work simultaneously instead of one agent taking each lease in turn.
5. *Can this agent still delegate?* Yes. `subagents` is on by default with this type unless set to `{"type": "disabled"}`.